**Plugins API rate limits**

The Plugins API, available to Claude Enterprise organizations, applies three limits to each organization:

- **Reads:** 300 requests per minute, covering every `GET` endpoint and marketplace validation.
- **Writes:** 60 requests per minute, covering creating a plugin or version, changing the served version (the one members get), deleting, setting or removing an installation setting, and updating a marketplace.
- **Marketplace validation:** 10 requests per minute across both validation endpoints, in addition to the read limit.

For a validation, both of its limits are checked before the request body is read.